**Tracking spend from a script that calls Claude Code**

Scripts can follow what their non-interactive Claude Code runs cost without opening the usage dashboard. Two cautions apply. The numbers are estimated on the client side, so the real bill may not match them. And a run that picks up an earlier conversation through `--continue` or `--resume` reports the conversation's full total, with earlier runs' spend counted in. The figures arrive as `total_cost_usd` and a per-model cost breakdown when `claude -p` is run with `--output-format json`:

```bash
claude -p "What does the auth module do?" --output-format json
```